Swimmers ask a community pool's assistant how warm the water is. The Go developer wrote the tool's function to return `(string, error)`, and the compiler rejects it as a handler.

The tool runner in the Anthropic Go SDK, a beta feature that runs Claude's tool use loop automatically, expects handlers to return `(anthropic.BetaToolResultBlockParamContentUnion, error)`. Text goes in the union's `OfText` field as a pointer to an `anthropic.BetaTextBlockParam`:

```go
type PoolInput struct {
    Pool string `json:"pool" jsonschema:"required,description=The pool name"`
}

handler := func(ctx context.Context, input PoolInput) (anthropic.BetaToolResultBlockParamContentUnion, error) {
    return anthropic.BetaToolResultBlockParamContentUnion{
        OfText: &anthropic.BetaTextBlockParam{
            Text: fmt.Sprintf("The water in %s is 80°F", input.Pool),
        },
    }, nil
}
```

The union is returned by value, the text block inside it takes an `&`, and the second return value is `nil` on success. This handler is the third argument to `toolrunner.NewBetaToolFromJSONSchema`, after the tool's name and description.